# Tracking speakers, participants and sharing in Zoom RTMS

A participant joining is event type 3 (PARTICIPANT_JOIN) and leaving is 4 (PARTICIPANT_LEAVE). A new active speaker is 2 (ACTIVE_SPEAKER_CHANGE), sharing uses 5 (SHARING_START) and 6 (SHARING_STOP), and video uses 8 (PARTICIPANT_VIDEO_ON) and 9 (PARTICIPANT_VIDEO_OFF). These numbers are separate from `msg_type`, where 8 means STREAM_STATE_UPDATE and 9 means SESSION_STATE_UPDATE. As handled in the Zoom plugin's SDK-free RTMS example (anthropics/knowledge-work-plugins), the events come over the signaling WebSocket in messages with `msg_type` 6, called EVENT_UPDATE.